Priya runs a small support team and has been trying out an agent she built while following the Claude Agent SDK workshop (the anthropics/agent-sdk-workshop repository). The answers look convincing, but she notices that the customer records and articles never change, no matter what happens in her real systems. She wonders whether something is cached.

Nothing is cached. Every tool in the Claude Agent SDK workshop is a mock that reads static JSON files. The knowledge base search, for example, loads `knowledge_base.json` and matches article titles against the query.

Any one of these tools can be swapped for a real API integration. Priya picks the tool whose data she cares about, rewrites the inside of its Python function so that it calls her live service, and leaves the other tools on mock JSON until she is ready to change them.